**Q: My understanding is that the Anrok plugin for Claude is read-only, so it can report on our tax data but can't change anything. Correct?**

No, the Anrok plugin does more than read. Its Claude marketplace listing describes it as "Read and update Anrok tax data," and names four actions it can take: creating a transaction, adding a customer, uploading a certificate, and mapping a new product to the right tax category. The tool list reflects this, with names such as create_or_update_transaction, create_customer, create_certificate and create_product sitting alongside the get and list tools that retrieve data from Anrok.